Four platforms support the Files API, Anthropic's store for files that are uploaded once and cited by `file_id`: the Claude API, Claude Platform on AWS, Claude Models on Google Cloud (Anthropic managed), and Microsoft Foundry (hosted on Anthropic). The Messages API works with it on every one of the four. Managed Agents has narrower coverage and is listed only for the Claude API, Claude Platform on AWS, and Claude Models on Google Cloud (Anthropic managed). Wherever either API is listed, it is available on all models.